The address of a page that Claude fetched in Excel, PowerPoint, Word or Outlook reaches a custom OpenTelemetry collector with its query string kept. The add-in removes the user name, password and anything after `#`, and writes `REDACTED` over the values of seven particular query parameters. If the text was no `http` or `https` address, `url` is left out and `url_host` reads `unknown`. These `web_fetch` details, like the `query` of `web_search` or `tool_search_tool_bm25`, are in `tool.input`, a size-capped content attribute of `agent.tool_execution` that serializes each tool's input. Only a Claude account sign-in allows web fetch and tool search.